Claude Desktop on third-party (3P) is the setup where Claude runs through a provider the organization chooses, like Amazon Bedrock. Since the week of December 14–18, 2026, its admins can have sign-in continue in the browser if the operating system's account broker is missing or fails. The option covers people who sign in with Microsoft Entra ID through that broker, either to the organization's LLM gateway or to its proxy for Amazon Bedrock.